After a merger, a media company has one Slack workspace and two Claude organizations, one for editorial and one for engineering. Both department heads plan to connect Slack to their own organization so that their staff can ask Claude for help in channels.

Only one of those plans can go ahead. Claude Tag, which is Claude working in a team's Slack channels on Team and Enterprise plans, pairs a Slack workspace with one Claude organization at a time. The same limit applies to an Enterprise Grid. A company with several Claude organizations should determine which one holds the pairing before it connects. Once the department heads agree, an Owner or Primary Owner of the chosen organization does the pairing.